The `tools` argument of `anthropic_beta_bedrock_agent`, the Anthropic Terraform provider resource for a Claude Managed Agents agent on Amazon Bedrock, lists the tool configurations available to the agent, up to a maximum of 256. Two tools, `web_fetch` and `web_search`, are not supported on Amazon Bedrock, and a `configs` entry naming either one fails with a 400 error.

```terraform
tools = [{ agent_toolset_20260401 = {} }]
```